A user of a thesis-writing assistant reopens a saved project, and every message she sends now fails with a 400 from the Claude API about Claude's earlier reasoning. Restarting the app changes nothing.

The edit is stored in the session. Preserved thinking checks that the conversation before a replayed `thinking` block is unchanged, and this saved history contains a change, so each request carries it along.

The developer can rescue the session by sending `prefix_mismatch_behavior: "drop_block"` under `thinking.block_binding`, with the `thinking-binding-controls-2026-08-01` beta, and storing that choice for all later requests. Where the setting cannot be sent, stripping the invalid thinking by hand is the remedy. Thinking produced afterward remains valid provided nothing before it changes again.

The rescue covers that session only. The developer still has to track down what made the edit, so that new sessions do not run into it.